**I thought structured outputs always match the schema, so we have no failure branch. Does that hold on Claude Sonnet 5.6? We run on the Claude API and Bedrock.**

You need a branch. In rare cases a Claude Sonnet 5.6 response doesn't match your schema, and it can then carry the stop reason `schema_enforcement_failed`. This covers both structured outputs and strict tool use. The earlier Sonnet and Haiku models that you'd migrate from don't return this value, so existing code probably ignores it.

When you see it, discard the response and retry, with a limit on the number of attempts. Amazon Bedrock behaves differently: it returns an error instead of that stop reason.